**My plugin works fine in Claude Code. Can I call it done?**

Not if your users will also run it on claude.ai or in Cowork. A Claude plugin is a folder that packages skills, MCP connectors, commands, and agents, and the Claude apps don't all load the same parts of it. Skills and commands load everywhere. A local MCP server, one the app starts as a command, loads in Claude Code and in Cowork sessions running on the person's computer, while chat ignores it. A top-level `bin/` directory blocks installation on claude.ai and in Cowork entirely. A clean Claude Code session won't reveal those differences, so test on every surface your users will use: Claude Code, claude.ai, and Cowork.